**What Cowork sessions in the cloud provide**

Sessions in the cloud are Cowork sessions on Claude Team and Enterprise plans that run on Anthropic's infrastructure rather than on a member's machine. Because the task doesn't live on one computer, work continues across desktop, web, and mobile. Scheduled tasks also run when the member's laptop is closed and no device is online at all.